# Code review: a `cma-values.yaml` for a GKE cluster

A teammate submitted this settings file for the `cma-sandboxes` Helm chart, which runs Claude Managed Agents (CMA) self-hosted sandboxes on Kubernetes. The target is a GKE cluster with the Agent Sandbox add-on, talking to `api.anthropic.com`.

```yaml
egress:
  cmaServer:
    public: true
    cidr: 10.20.0.5/32
```

**`platform` is missing.** It is one of three settings that must come from us. The value is `gke` for GKE with the add-on. The alternatives are `eks`, and `generic` for any other cluster running the upstream controller.

**`egress.cmaServer` names two locations.** It says where the CMA server is and takes exactly one form. `public: true` covers `api.anthropic.com` or a custom base URL on a public address. `cidr` is for a server on a private address outside the cluster, and `pods` gives the `namespace` and `matchLabels` of a server inside it. Those last two use `port` for the server's port. Drop `cidr`.

**Nothing keeps sandboxes off the cluster's API.** Add `egress.clusterCIDRs` with the API endpoint and any range of ours outside the private ranges. The only substitute is `egress.clusterIsPrivate: true`.

```yaml
platform: gke
egress:
  clusterCIDRs:
    - 203.0.113.10/32        # the cluster's API endpoint
  cmaServer:
    public: true
```

**Defaults to confirm.** `gke.dns` describes how the cluster serves DNS and stays `kubeDns` unless changed, with `gke.kubeDnsUpstreamIP` as its companion setting. Autopilot defaults to Cloud DNS for GKE, which needs `gke.dns: cloudDns`. `gke.sandboxAPIVersion` is `auto` unless we name `v1alpha1` or `v1beta1`. With `sandbox.workspace.storageClassName` omitted, each session's `/workspace` volume uses the class that `kubectl get storageclass` marks `(default)`.